# The structured files of a matter: matter.md and history.md

In the privacy-legal plugin of Anthropic's claude-for-legal repository, the matter-workspace skill gives every matter (one client or engagement) its own folder. Two files in that folder follow templates.

**matter.md describes the matter.** It opens with a work-product header, which is set by `## Outputs` in the plugin config and differs by role. The title follows, then four fields: Slug, Opened (a date written YYYY-MM-DD), Status, and Confidentiality, which takes one of three levels: standard, heightened or clean-team. Six headed parts make up the body: Parties (client and counterparty), Matter type, Key facts, Matter-specific overrides, Related matters and Notes on confidentiality.

Three of these carry particular guidance. Key facts runs to 2–5 sentences and covers what the matter is about, who the stakeholders are, what's at stake and what makes it different from the default playbook. Matter-specific overrides holds any departure from the practice-level playbook that applies to this matter and only this matter; the template illustrates it with a liability cap, a tone instruction and a governing-law requirement. Notes on confidentiality says why a matter is heightened or clean-team, who may see its files, and whether cross-matter context (reading across matter folders) is permissible for it even if that setting is globally on.

**history.md records what happened.** It is an append-only event log with the newest entry at the top. The skill seeds it with one dated entry:

```markdown
## [YYYY-MM-DD] — Matter opened

Intake completed. Slug: `[slug]`. Status: active.
```

That opening entry also has room for any initial context worth preserving beyond what matter.md holds.